"Can the status badge say Paused after I hit interrupt?" asks the operations lead at a bike-share company, whose tool writes a monthly report for every docking station.

The badge can't honestly promise that. The reports come from dynamic workflow runs, multi-phase jobs started by an agent on Claude Managed Agents (beta). After a `user.interrupt` the session's runs might pause or might keep running, and their events might not show which. Code that infers the state from the event stream would be guessing.

A safer label is "Interrupted, work may still be in progress". The tool can then offer two explicit actions, each a `user.message`: one asks the agent to continue its runs, the other asks it to stop them. An ending is something the client can observe, since a run that ends after the interrupt still sends `workflow_run.status_ended`.